An agronomy startup answers growers' questions about crop disease with the Claude API. When the monthly invoice jumps, the developer's first instinct is a one-line edit: swap in a cheaper model and lower effort at the same time.

That edit belongs at the end of the work. Model choice, effort, budgets and multi-model architectures are tradeoffs: they exchange cost for intelligence. Each one changes what the model can do, and overshooting costs quality, here in the form of worse advice to growers.

The free wins come first: prompt caching, input-token hygiene, loop hygiene, output-token hygiene and batch processing. They reduce the bill without lowering output quality, so they carry none of that risk. The developer should work through them, measure cost per completed task again, and only then decide whether a model switch or effort change is still needed.